Counsel for a marketing agency remembers that a client's email promised payment by month's end, but she does not have the message open. A direct quotation would look forceful in the letter.

The demand-draft skill in the claude-for-legal litigation-legal plugin rules that out. Claude is told never to put quotation marks around words attributed to the counterparty, their counsel, a witness or any document unless it has the exact passage. It paraphrases instead and adds a placeholder:

```
Your [date] email stated X [verify exact quote — email cite pending].
```

Every `[verify exact quote]` must be flagged in the reviewer note before the letter leaves. The skill's reasoning is that the counterparty will test every quoted line, and that a misquoted contract provision is the fastest way to lose credibility with opposing counsel on the first round.